**If I run `claude -p` with `--output-format json`, do I have to strip the unrecognized-model notice out before parsing?**

No filtering is needed. In non-interactive mode with `-p`, Claude Code writes the `[claude-code:unrecognized_model]` line to stderr under every `--output-format`, so stdout can be parsed as it is. This line is the notice Claude Code emits when it sends a request for a model ID that its version doesn't recognize.

The destination changes with how you run Claude Code. In an interactive session or a background session, the line goes to the debug log instead of stderr. To read it there, run with `--debug` and open `~/.claude/debug/<session-id>.txt`.